**Q: For `delete` in my Claude Agent SDK session store, is removing the one record for that key enough?**

Not when the key is the main one. `deleteSession({ sessionStore })` calls your `SessionStore`'s optional `delete` method, whose TypeScript signature is:

```typescript
delete?(key: SessionKey): Promise<void>;
```

A key with no `subpath` refers to the main transcript, and deleting it must cascade to all subkeys for that session, such as subagent transcripts. The same operation must remove the session's summary entry, so that the deleted session stops appearing in the results of `listSessionSummaries`, the optional method that returns session metadata. You can also leave `delete` undefined. Deletion then becomes a no-op, which suits append-only backends. The Python method is named `delete` as well.